**Thinking is off in my Claude Sonnet 5 requests, and web search barely gets used. Related?**

Yes, the two are linked. When you disable thinking on Claude Sonnet 5, the model becomes less inclined to call tools or even to consider running a search. Thinking is disabled when a Claude API request carries this setting:

```text
thinking: {type: "disabled"}
```

If your application depends on tool calls and thinking has to stay off, put an explicit nudge in the system prompt. For a search workflow, it could read:

```text
Use the web search tool before answering any question about recent events or current figures.
```

Adaptive thinking is on by default for Claude Sonnet 5, so this concern applies to requests that turn it off.